While comparing public MCP servers for a data pipeline, a security analyst spots an entry that looks malicious. Its publisher evidently passed the ownership check, so he wonders whether the entry is there to stay.

It can be removed. The MCP Registry, the official centralized metadata repository for publicly accessible MCP servers, is in preview and includes manual takedown among its spam prevention mechanisms. The registry maintainers can manually remove spam or malicious servers. What content gets removed is detailed in the registry's Moderation Policy, which is where the analyst should check whether this entry qualifies. Manual takedown sits beside two other mechanisms, namespace authentication and character limits with validation. Community reporting capabilities are only under consideration as a future measure, so he shouldn't count on them as an existing feature.